A release manager leaves Claude Code in the desktop app watching a long series of builds and goes to lunch. On her return, she notices that the suggested next prompts she normally sees have become rare, and she wonders whether something was switched off.

The slowdown is deliberate. Claude Code 2.1.349 (December 16, 2026) changed prompt suggestions to appear less often after 8 turns in a row started by background tasks. The change applied to cloud sessions, the desktop app and VS Code, and its purpose is to save usage until you're back.

During her lunch, the background builds started one turn after another with no message from her, and the run passed 8. Suggestions were made less frequent rather than removed, so she has no setting to repair and simply continues the conversation.